**Estimated thinking tokens while streaming from PHP**

Token estimates inside the deltas of a thinking block became available to streaming PHP code on 2026-05-21. The figures are estimates, and the feature was a beta named `thinking-token-count`, supported from Anthropic PHP SDK 0.24.0. One week later, on 2026-05-28, version 0.25.0 brought system blocks placed mid-conversation and details on output tokens, under the name `usage.output_tokens_details`.